A legal team's own positions, stored in `~/.claude/plugins/config/claude-for-legal/commercial-legal/CLAUDE.md`, decide whether each NDA check comes out GREEN, YELLOW or RED, the three triage buckets for signing, targeted lawyer review and stopping. No thresholds are built into the triage instructions themselves, which name only the categories that Claude should examine. That list of categories is the detailed check reference in the nda-review skill, part of Anthropic's commercial-legal plugin.